**Where the JWT goes when opening an approval**

Besides the client ID, your back end sends a JWT when it posts the pushed authorization request that opens a Linked billing approval with `auth.claude.com` (Claude Platform OAuth, beta). Its type is declared as `urn:ietf:params:oauth:client-assertion-type:jwt-bearer` in `client_assertion_type`. Python code can load the token from the file whose path is in the `CLIENT_ASSERTION_FILE` environment variable:

```python
import os
from pathlib import Path

jwt = Path(os.environ["CLIENT_ASSERTION_FILE"]).read_text().strip()
```

This token is the client assertion, and its field is `client_assertion`.